**The `key` member and its repeat count**

`key` is the member tool of `computer_toolset_20260801`, Claude's computer use toolset, that presses keys. Its input can include an optional `repeat` count between 1 and 100. Handlers carried over from `computer_20251124` or `computer_20250124` need an update: one that skips fields it does not recognize would press the key a single time regardless of the count. In this Python sketch, `press_key` stands for the application's own function:

```python
def handle_key(params):
    for _ in range(params.get("repeat", 1)):
        press_key(params)
```